Two colleagues at a wealth manager sit down on the same afternoon with different aims. A solutions architect only wants to learn how per-user settings reach the Claude Office add-in, while an engineer is ready to write the service that sends them.

Both can run `/claude-for-msft-365-install:bootstrap`, from the claude-for-msft-365-install plugin in Anthropic's anthropics/financial-services repository. The command tells Claude to work out which mode applies before walking through the spec of the bootstrap endpoint, the admin-hosted HTTPS handler that returns per-user JSON.

For someone who just wants to understand it, Claude is told to answer from the guide, where common questions concern the response shape, `{{...}}` templates and CORS. For someone building one, Claude is told to ask whether this is a new handler or an existing one, and whether it runs on Lambda, Cloud Function, Express, Python or something else, and then move to scaffolding.